Getting a higher web search rate limit for an organization on Claude Platform goes through sales. Finding out the current limit and making that contact both happen in one place in the Claude Console. A team whose large Message Batches API jobs run many searches, and are throttled per organization, can look up its number and ask for more on the Rate limits page (https://platform.claude.com/spending/rate-limits).